Sofia, a financial adviser, notices that the expected earnings per share on a company summary differs from the accounting figure she remembers after the company's large one-off charge. She wants to know which kind of number she is reading.

The table is the Consensus Estimates section of the Equity Research Tear Sheet, from the S&P Global plugin's tear-sheet skill (repository anthropics/financial-services). It shows what the Street expects for two fiscal years:

```
| Metric | FY[year] Est. | FY[year+1] Est. |
|---|---|---|
| Revenue | | |
| EPS (normalized) | | |
| EBITDA | | |
```

The skill tells Claude to use normalized/adjusted EPS (earnings per share) where available. Its reason is that GAAP EPS can be distorted by one-time items and is less useful for forward estimates. Sofia should keep that basis in mind before comparing the estimate with a GAAP figure.